**Q: I just hooked my work-order app up to Claude through Zapier using the Small Business plugin. How is Claude supposed to prove it's actually reading my data?**

It runs a live test on your real use case. The Zapier reference (`use-zapier.md`) of the build-connector skill in Anthropic's Small Business plugin lays out the sequence. Claude first calls `inspect_zapier_actions` with the `tool_name` of the chosen read action, which returns that action's exact parameter schema. It then calls `execute_zapier_read_action`, shows you the real data that came back, and asks whether it is correct. The reference calls this the only way to confirm that the connection is reading your actual data and that nothing was quietly left unmapped.